**What each MCP event delivery mode asks of an implementer**

Supporting webhooks means making outbound HTTP requests and adding SSRF (server-side request forgery) hardening. Supporting push means holding a connection open, and supporting poll means keeping a history or a buffer of events. Universal compatibility would be welcome, but each of these costs is too much to demand of everyone. So the opt-in Events extension of the Model Context Protocol (MCP), defined by SEP-3415 of 2026-10-05, makes none of its three modes mandatory. The choice may be revisited if deployments converge on a common subset in practice.